**Our data team maintains an approved set of queries. Is there a way in Claude Data to mark those as official so people building dashboards use them?**

Claude Data has a feature for this called certified queries, which is generally available on Team and Enterprise plans. Your data team certifies the official queries it has approved, and new dashboards can then reuse those queries. Any chart built on a certified query carries a badge, so someone looking at a chart can see that it rests on a query the data team certified. The feature needs a data connector, such as a warehouse or CRM.